The three layers of a Claude Code request change at different rates, which matters for prompt caching. The system prompt layer changes when the set of loaded tool definitions changes. The project context layer (CLAUDE.md, auto memory, unscoped rules) changes at session start or after `/clear` or `/compact`. The conversation layer changes on every turn. These are the common triggers and not a complete list.